**`environments.WorkPoller` and `environments.EnvironmentWorker` have their own key**

`environments.WorkPoller` and `environments.EnvironmentWorker` are the environment work poller and worker in the Anthropic Go SDK. They are given their own key, so in the release for Claude API version `2026-10-21` they leave a hand-set `X-Api-Key` out of their own requests. The TypeScript SDK v1 poller and worker are also given their own key, and they omit both `X-Api-Key` and `Authorization` default headers. In Go, a hand-set header is one added like this:

```go
option.WithHeader("X-Api-Key", apiKey)
```